# Send now, send later, or send nothing: timing four tool results

Async tools in the Claude Messages API let a custom tool reply with a running result (`status: "running"`) and follow up with late results. Where that pattern is rejected with a 400 error, the fix often comes down to when the result goes out.

**Send after the tool finishes: a call to a tool that isn't custom.** Suppose an agent marks a long bash tool call as running. Only custom tools defined in the request can have async calls, which excludes the bash tool and the wait tool. The API returns `only when the call's tool is a custom tool that the request defines`. One final result, sent when the tool has completed, replaces the call's results in `messages`.

**Send after the tool finishes: a first result with `tool_reference` blocks.** A running first result that carries these blocks returns ``a `tool_result` that holds a `tool_reference` block``. Substitute one final result that has nothing except the blocks. Adding a sentence of text beside them triggers `cannot be mixed with other content`.

**Send before a deadline: a call made by Claude's code.** In programmatic tool calling, the code waits about 4 minutes and can't take a running result. If the work fits, answer once at the end. If it doesn't, answer within the window with one final result that reports the work as continuing. A later tool call, for example to a status-reporting tool, can bring Claude the output.

**Send nothing yet: an emptied progress update.** A progress update with `tool_reference` blocks must lose them, and Claude won't see what was cut. An update with no other content is deleted entirely. When that empties the `user` message, hold the request until the call's next result is ready.